**Served version changed, yet the plugin still reads pinned**

*`served_version_pinned` is `true` on our Claude Enterprise plugin, nobody selected a version, and `served_version_id` moved after an admin saved an edit. How?*

That can happen when the pin was last set in claude.ai. In that case the outcome of an administrator's save depends on what the newest version was just before it.

If the newest version was the served one, or one waiting on its content scan, the saved version might become the served version with nobody choosing it, and `served_version_pinned` stays `true`. If the newest was some other version, such as a Plugins API upload that is not served yet, the save is stored and is not served until someone chooses it.